**Q: One of the settings in my Claude Code skill has no effect, but there's no error message anywhere. Wouldn't a typo get flagged?**

It would not. Claude Code ignores a frontmatter field that it doesn't recognize, and it reports nothing when that happens. A field name in the YAML at the top of `SKILL.md` has to match the documented name exactly, hyphens included.

Compare your spelling character by character. The field that stops automatic triggering, for example, must read:

```yaml
disable-model-invocation: true
```

Drop a hyphen or swap one for an underscore, and the line is silently ignored. Field names are lowercase words separated by hyphens, and `when_to_use` is the single exception that uses underscores.